Members of a birdwatching club often leave the same Claude chat open on a phone and a laptop. When both devices send a follow-up to the same reply, only one of them can extend the conversation that the server is holding.

The club's app uses message threads, a beta feature of the Claude Messages API. A thread is append-only, and each response `id` can be continued once. A follow-up, called a continue request, carries only the messages added since the previous response and points at the latest `id`:

```json
"thread": {"type": "continue", "previous_message_id": "<previous response id>"}
```

The fix is for the backend to hold one current `id` per chat, replace it after each response, and have both devices continue from that value. Every one of these requests also carries the beta header `message-threads-2026-08-12`.